`user_info:read` is a Zoom classic OAuth scope with the description "View user info". Its list of associated APIs has a single entry, Get a user. This mapping comes from the classic scopes reference of the Zoom plugin for Claude in anthropics/knowledge-work-plugins, which files the scope in its User group and cites Zoom's developer documentation on OAuth scopes.